**Q: One of our services is showing no traffic at all and I can't tell if it's broken. Which part of the Rootly plugin for Claude fits?**

That is a case for the `service-health` skill, since zero-traffic questions are among its listed uses. The skill assesses whether a service is down, healthy or deteriorating. It works from the service's errors, latency and traffic, together with the baselines for those measures. Other uses named in the plugin's Claude marketplace listing include recurring spikes, health checks and trends. Investigating an outage or active incident with Rootly context belongs to a different skill in the plugin, `incident-response`.